**An end customer doesn't turn up in the downloaded EFS list**

When a search of the Enterprise Frontier Safeguards (EFS) eligibility list finds no entry for an end customer, a platform on Amazon Bedrock asks its Anthropic account team. That team also has a script for searching the downloaded list. To see which list version it is working with, the platform reads the entries returned by the beta method `client.beta.user_profiles.eligibility_lists.list(...)` in the Anthropic Python SDK. Every entry gives its ID as `version.id`, its file size as `version.file.size_bytes`, and its SHA-256 value as `version.file.sha256`.